**Q: Does the returns-analysis skill say anything on tax?**

Yes, one of its important notes covers it. The returns-analysis skill, found in the valuation-reviewer plugin of Anthropic's anthropics/financial-services repository, states that tax considerations can materially affect after-tax returns in a private equity deal. It names two examples: whether the transaction is an asset deal or a stock deal, and a 338(h)(10) election. The note is a caution, and the repository's README adds that nothing in the repository constitutes investment, legal, tax or accounting advice. Its agents draft analyst work product for a qualified professional to review, and users remain responsible for verifying outputs.